Geo-locations, devices, ad sizes, creatives, audiences, products, and deal lists are the seven kinds of PubMatic items that a Buyer or Activate Advertiser account can work with from Claude under a single capability. Among PubMatic account types, the Claude marketplace listing assigns this capability to Buyer or Activate Advertiser. Its name is catalog and targeting, and it forms part of the PubMatic MCP connector, a Model Context Protocol integration operated through natural-language prompts.